A possible paid license tier, rate limits and vendor deprecation are the catches of wrapping a documented API in a scoped custom MCP server; in return the data is real-time, with upkeep falling on whoever built it. Silent breakage after schema changes and a possible loss of vendor support are the catches of reading from a read-only database view or replica, which delivers near-real-time data and shares upkeep between the builder and the customer's database administrator. Both cost a medium amount to build. In the Claude for Manufacturing plugin's access ladder for connecting plant systems, they are Tier 3 and Tier 4.